Code that can read and write your files, start processes, and make network requests under your permissions should come only from trusted authors and marketplaces. That warning applies to every Claude Code mod, the event-handler plugins that change how Claude Code looks and behaves. Once you trust one, install it by joining the plugin name and marketplace name with `@`. From the shell, for plugin `token-chart` and marketplace `your-org`:

```
claude plugin install token-chart@your-org
```

Inside a Claude Code session, the same install is:

```
/plugin install token-chart@your-org
```